The Model Context Protocol (MCP) schema, version 2026-07-28, defines four current enum schemas for `elicitation/create` form fields that offer a fixed list of choices. `TitledSingleSelectEnumSchema` and `UntitledSingleSelectEnumSchema` let the user pick one value. `TitledMultiSelectEnumSchema` and `UntitledMultiSelectEnumSchema` let the user pick several. The titled variants attach a display title to every option, and the untitled variants list bare values. A fifth schema, `LegacyTitledEnumSchema`, will be removed in a future version, and `TitledSingleSelectEnumSchema` is its replacement.